**How do I see which plugins are in one of our Claude Tag bundles?**

Use the Get Bundle Plugins method, a beta organization endpoint for Claude Tag in the Claude API. You send a GET request with the Bundle's identifier in the path:

```
GET /v1/organizations/claude_tag/bundles/{bundle_id}/plugins
```

What comes back is the set of identifiers of the Plugins that this Bundle holds. The response carries the Plugin IDs in a `plugin_ids` array, alongside the Bundle's own ID and a type marker. Replace `{bundle_id}` with your Bundle's identifier, which begins with `capp_`.